Kwame manages firewall rules for a property rental portal. To tag visits from Claude's hosted browsers, he pasted one complete User-Agent from his logs into an exact-match rule:

```
Mozilla/5.0 (X11; Linux x86_64) AppleWebKit/537.36 (KHTML, like Gecko; compatible; Claude-Agent/1.0) Chrome/154.0.0.0 Safari/537.36
```

That rule is fragile. Anthropic-hosted browsers, which some Claude products such as Claude Duet use to complete tasks at a user's direction (agentic browser use), send the browser's own User-Agent with the `Claude-Agent` token added. Other parts of the string can change, and an exact match would then miss the traffic.

The fix is to match on the `Claude-Agent` token instead of the full string. Kwame should pair that with a check of the source IP against the addresses under Claude-Agent at https://claude.com/.well-known/sail, because anyone can send the same header.